**Briefing: MakeBox for Etsy in the Claude plugin marketplace**

MakeBox for Etsy is a plugin listed in the Claude plugin marketplace on claude.com. Its intended users are people who sell on Etsy, and its listing names four areas of work: Etsy SEO, listing creation, keyword research and shop management. SEO stands for search engine optimization, the work of making a shop's items easier to find in search.

Two setup points come with the plugin, and they concern two different connections.

The first is the link between the plugin and MakeBox. Installing MakeBox for Etsy is followed by a single sign-in to MakeBox. The listing gives the route for Codex users as a sequence of menu choices: Settings, Plugins, MCPs, makebox, Authenticate.

The second is the link between MakeBox and the seller's Etsy shop. That connection is made in MakeBox, and the plugin is never the place where it happens. In the listing's words, "your Etsy shop is connected in MakeBox, never through this plugin."

A seller reading the listing therefore has two things to keep apart. Authenticating in the plugin signs the seller in to MakeBox, once. Attaching the Etsy shop is a matter handled inside MakeBox.